A developer who wants a Zoom meeting to sit inside a div on a web page, with an extractable UI that can be customized, needs Component View. One who wants Zoom's interface to fill the entire page needs Client View. These two are the web UI choices that the Zoom Meeting SDK provides, according to the Meeting SDK skill (`build-zoom-meeting-sdk-app`) of the Zoom plugin in `anthropics/knowledge-work-plugins`.